**Questions and Answers: Approvals in Claude in Chrome**

*What can Claude do in my browser?*
Claude in Chrome is a Chrome extension through which Claude interacts directly with web pages on your behalf. It reads content, clicks, types and navigates sites.

*Will Claude ask before going to a new website?*
That depends on your permission mode, the setting that governs when Claude requests approval.

*Can I cut down on approvals for sites I trust?*
Yes. Site-level permissions can be granted for trusted websites, and they let Claude work without repeated approvals. They apply to those specific domains.

*Does Claude always pause before sending an email or submitting a form?*
Not necessarily. Whether Claude seeks approval before clicking "send," "publish," "post," "submit" or a similar action button turns on your request and your permission mode. This covers sending emails, posting to social media, submitting forms and messaging other people for you.

*How do I get to review those actions first?*
Write in your prompt that you want to review them. Also consider switching the mode to Manually approve, which appears as Ask before acting in the classic side panel.

*What does reviewing look like during calendar prep?*
Suppose Claude examines tomorrow's Google Calendar and reports two meetings without rooms and one without a video link. Claude is able to book rooms and add links directly to the events. You can read its suggested fixes, then approve them, adding a preference such as a room on the 6th floor if one is available.